**Q: We're a CMake shop. Am I right that a Zoom Meeting SDK app on Windows can be built without setting Visual Studio project properties?**

You are right. The Meeting SDK Windows reference in the partner-built Zoom plugin for Claude (Anthropic's knowledge-work-plugins repository) offers a CMakeLists.txt template as an alternative. It needs CMake 3.16 at minimum and requires C++11. These lines find the packages, set the paths and link the target:

```cmake
find_package(jsoncpp CONFIG REQUIRED)
find_package(CURL REQUIRED)

include_directories(
    ${CMAKE_SOURCE_DIR}/SDK/x64/h
    ${CMAKE_SOURCE_DIR}/SDK/x64/h/meeting_service_components
    ${CMAKE_SOURCE_DIR}/SDK/x64/h/rawdata
)

link_directories(
    ${CMAKE_SOURCE_DIR}/SDK/x64/lib
    ${CMAKE_SOURCE_DIR}/SDK/x64/bin
)

target_link_libraries(YourApp
    sdk.lib
    JsonCpp::JsonCpp
    CURL::libcurl
)
```

`YourApp` is the template's executable target. The SDK paths in the template are written for x64.